**What tone is Claude supposed to take when the cookbooks repo's issue command drafts a reply?**

The `review-issue` command, defined in `.claude/commands/review-issue.md` in Anthropic's claude-cookbooks GitHub repository, has Claude review a GitHub issue and draft a response to it. Its Response Tone Guidelines open with two instructions: "Be professional, friendly, and concise" and "Thank contributors for their engagement."

A drafted reply should therefore be short, courteous and warm, and it should include thanks to the person who took part. The command's example replies follow this pattern: the bug report template begins "Hi @username, thanks for the detailed report!" and the proposal decline template ends with "Thanks for your engagement with the SDK!"